**Finding participants and managing roles in the Zoom Video SDK for Web**

Learning who is in a session relies on `getAllUser()`, `getCurrentUserInfo()`, `getUser(userId)`, `getSessionHost()` and `getSessionInfo()`, while `isHost()`, `isManager()` and `isOriginalHost()` answer role questions with booleans. Code should allow for `undefined` from `getUser` and `getSessionHost`. Role and membership changes use the host controls `makeHost(userId)`, `makeManager(userId)`, `revokeManager(userId)`, `removeUser(userId)`, `changeName(name, userId?)` and `reclaimHost()`. The Zoom plugin's navigation guide places both groups directly on the `VideoClient` singleton.

```js
const client = ZoomVideo.createClient();
const user = client.getUser(userId);
if (user !== undefined) {
  client.makeManager(user.userId);
}
```